**Does Claude's "bound to a different conversation" 400 give any hint about which part of my request I broke?**

It often does. The error means a thinking block failed the prefix check, which verifies that the content before the block is unchanged since Claude produced it. Where the Claude API can work it out, the message adds a sentence naming the difference. It might point to `system`, to `tools`, to the first message or block that differs, to content that went missing or appeared, or to an earlier thinking block that is absent or out of order. Whatever it names, the edit lies before the first block the API reports, so search there. Read that sentence yourself when debugging, but don't match on it in code, because its wording can change.